**Lookup table: when the first call you reach for in the Claude Java SDK does not fit**

Several Claude API features have more than one entry point in Java. Find your situation in the left column.

| Situation | Use this |
|---|---|
| The system prompt should be cached | `.systemOfTextBlockParams(...)` |
| A tool definition should carry cache control | `Tool.builder().cacheControl(...)` |
| Cache control belongs on the request itself | `.cacheControl(CacheControlEphemeral)` on `MessageCreateParams.Builder` |
| The PDF is available at a URL | `.source(UrlPdfSource.builder().url("https://...").build())` |
| The document is already in the Files API | `.fileSource(id)` |
| The provider lacks server-side refusal fallbacks | `BetaRefusalFallbackInterceptor` |

**Caching rows.** Prompt caching is requested by attaching a `CacheControlEphemeral` object. The plain `.system(String)` overload cannot carry one, so a cacheable system prompt is written as a list of `TextBlockParam` blocks, each of which accepts `.cacheControl(...)`:

```java
.systemOfTextBlockParams(List.of(
    TextBlockParam.builder()
        .text(longSystemPrompt)
        .cacheControl(CacheControlEphemeral.builder().build())
        .build()))
```

Tool definitions and the top-level request builder accept the same kind of object.

**Document rows.** Both calls belong to the `DocumentBlockParam` builder. They let a request refer to a document without embedding it as base64, the first by web address and the second by Files API ID.

**Fallback row.** Refusal fallbacks are an opt-in mechanism for refused requests, recommended by default for new Claude Fable 5.2 (`claude-fable-5-2`) code. The server-side form is the beta `fallbacks` request parameter. Where a provider does not support that form, Java code uses the client-side interceptor from the SDK instead.